**Asking many questions about one long document**

Picture a tool that puts a lengthy manual in the `system` prompt and sends question after question about it to the Claude API. The recurring manual need not be billed at the full rate each time. After a first call that pays in full, later calls can pay a much lower price for that part of the input. The feature responsible is prompt caching. The discount covers only the cached portion, and a budget should use the cache read price of the specific model, because that price varies by model.